Ample Computer gives Claude file storage in the form of storage buckets, which hold images, uploads and other files. According to the plugin's Claude marketplace listing, Claude can create these buckets and share files with a public link. Seven bucket tools are listed:

```
ample_bucket_create
ample_bucket_credentials
ample_bucket_delete
ample_bucket_get
ample_bucket_list
ample_bucket_publish
ample_bucket_put
```